**Q: Are eval tasks that combine retrieval, reasoning and formatting always a mistake?**

No, it depends on what you want from the score. The "one capability per task" check in the eval-audit-and-sweep audit checklist, part of Anthropic's "Picking the Right Model" workshop, asks whether a failing task tells you what failed. A task that needs retrieval, reasoning and formatting all to work will show 0 whenever any one of them breaks, which makes the score undiagnostic. The checklist considers such tasks fine for a headline end-to-end number. Claude should flag them when the user wants to know why systems differ.